The `ncr-writeup` skill in the Claude for Manufacturing plugin needs no connector to produce a nonconformance report. A pasted finding and an uploaded drawing are enough for it to run. If there is no inspection export, the skill works from the finding as it was described, and the measurements in the report are whatever the inspector reports.